Clear roles, a written north star, gradual release, and the right information access make up a set of four principles for keeping a human-agent team healthy. They matter to teams moving into multiplayer AI, where humans and AI agents work as one team. Someone who wants to learn to apply these four will find them taught in the Claude Academy course called "Building Effective Human Agent Teams (Beta)".